**Interface reference: commands and indicators updated in Claude Code 2.1.251**

This reference covers slash commands and on-screen elements whose output or availability changed in Claude Code 2.1.251 on August 28, 2026.

**`/cost`.** The output gained a prompt-cache line scoped to the session. Its four readings were hit ratio, misses, tokens re-cached, and warm or cold state. Authors of status line scripts received a matching object named `prompt_cache`.

**`/schedule`.** MCP servers configured in Claude Code cannot be attached to cloud routines. The command used to signal this with nothing more than "No MCP connectors". In this release it began explaining the restriction, so a user whose Claude Code setup included MCP servers could see why a routine could not use them.

**`/radio`.** Availability widened to four platforms: Bedrock, Vertex AI, Foundry and Claude Platform on AWS. The command also became usable with telemetry disabled.

**`/remote-control` and the VS Code footer pill.** In the VS Code extension, the Remote Control banner gave way to a pill in the footer. The pill appeared in two states, while Remote Control was on and after it had failed, and it opened the session on claude.ai/code. Turning Remote Control on or off was done with the `/remote-control` command.

Of these four, the footer pill was specific to VS Code. Anyone who does not see the behavior described here can run `claude --version` to compare the installed version with 2.1.251.